**Q: New admin here. What are the actual clicks to switch a Claude model on or off for our whole Enterprise organization?**

Open Organization settings > Models in Claude Enterprise and find the model under Model access. To enable it, switch its toggle on, open the role dropdown, select the roles that can access it, and click "Save." Disabling goes in the opposite order: open the role dropdown and deselect the roles first, then switch the toggle off and click "Save." If any custom role uses that model as its default model, you'll be prompted to change the role's default, and the change can't be saved until you do. Haiku models are the exception and can't be disabled.